**My impression is that once Claude connects to our dev tools and databases, we give up control over who can do what and what gets logged. True?**

That isn't the case with desktop extensions for Claude Desktop. These are installable packages that run Model Context Protocol (MCP) servers locally on the user's machine, and enterprises build them to connect Claude securely to development tools and databases. In doing so, they maintain complete control over three things: authentication, authorization and audit logging.

Desktop extensions can integrate with locally installed tools like Docker, IDEs and databases, and they can query private databases and APIs without VPN configuration. Organization owners also decide which extensions users can access through the desktop extension allowlist.